**GitHub proxy and MCP connectors in Claude Code cloud sessions**

GitHub and MCP connectors each have a route out of a Claude Code cloud session that doesn't go through the session's network allowlist. GitHub traffic uses a separate proxy. MCP connectors that you enable in your own environments travel through Anthropic's servers. Both therefore work at **None**, **Limited**, and **Full** network access. Shared environments differ: one set to **None**, or ever saved at **Limited** with **Allow package managers** cleared, can start sessions without the connectors whose hosts aren't listed.